September 15, 2026 is the date on the Claude changelog entry in which Anthropic announced a beta for sales work. The entry described a plugin that brings a seller's accounts, opportunities, and pipeline into Claude, and it carried the Beta label. That plugin, built with Salesforce, is named Salesforce in Claude.